The contractor who connected Claude to a campground network's reservation system has moved on, and the new developer can't tell who issued the root certificate that is about to run out. The deployment files of the Claude Enterprise MCP tunnel answer that. If no certificate was supplied, the Helm values contain neither `caSecret` nor `serverCertSecret`. On Docker Compose, the sign is `--register-ca` on the `setup` service.

In that case the setup component created the certificate authority (CA), and the procedure to follow is "Replace the CA that setup created." It is only for installs with no supplied certificate. If either `caSecret` or `serverCertSecret` turns up in the Helm values, a different procedure applies. A `kubectl apply` or Kustomize install also doesn't use it; those follow "Replace the CA of your server certificate" with the Helm steps.